**I typed our VAT ID into the form while signing up for Claude's Team plan. I figured it was just a free-text note, so a typo wouldn't matter much, right?**

Take care with it, because accuracy matters here. During Claude Team plan signup, you're able to proceed if the Tax or VAT ID is entered correctly. Check what you typed against your organization's actual ID before moving on. The order of steps is to enter your address information, wait for the optional Tax or VAT ID field (it appears only when the address is eligible for tax purposes), enter the ID in that field, and continue with the signup once it is correct.